Cached reads at $1, $0.25 and $0.20 per million tokens mark three generations within two Claude model families. The $1 rate belongs to Claude Fable 5 and Mythos 5, and $0.25 to Fable 5.1 and Mythos 5.1; those four otherwise match at $10 input, $12.50 for a 5-minute write, $20 for a 1-hour write and $50 output. The $0.20 rate goes with Fable 5.2 and Mythos 5.2, priced at $8 input, $10 and $16 for the two writes, and $40 output. These are prompt caching prices, and Mythos 5, 5.1 and 5.2 are in limited availability.